Beatriz, a budget owner at a media company, opens a new internal chart and sees that one developer apparently spent $186 on a single model in Claude Code yesterday. She messages the engineer who built the chart.

The chart is off by a factor of one hundred. Its data comes from the Claude Code Usage Report, the beta Claude API endpoint `GET /v1/organizations/usage_report/claude_code`. Each entry in a record's `model_breakdown` array, which splits usage by model, has an `estimated_cost` object:

```json
"estimated_cost": {
  "amount": 186,
  "currency": "USD"
}
```

`estimated_cost.amount` is expressed in minor currency units, which for USD means cents, so 186 is $1.86. `estimated_cost.currency` holds the currency code, for example `USD`. The engineer divides USD amounts by 100 before display and labels the column as an estimate, since the field reports an estimated cost.